**Telling spent credit from expired credit**

Credit leaves a Claude for government billing account (the funding pool for organizations in a tenant) either by being spent or by expiring unspent. An owner who can see the balance on the Billing page finds both amounts below it, in text such as "$20,000.00 used (5%) · $280,000.00 expired". Counting starts from the last addition of credit and resets to zero at the next one. Adding the balance to the two figures gives the displayed total. This item is labeled "Used and expired".